**An annotated Get chat messages response (Compliance API)**

The JSON below is a shortened reply from `GET /v1/compliance/apps/chats/{chat_id}/messages`, an endpoint open only to Claude Enterprise organizations whose Compliance Access Key holds `read:compliance_user_data`.

```json
{
  "id": "claude_chat_01H5CWunD7RpVJ5bHa8RCkja",
  "name": "Product Requirements Discussion",
  "href": "https://claude.ai/chat/abcdef01-2345-6789-abcd-ef0123456789",
  "chat_messages": [
    {
      "id": "claude_chat_msg_01M8tFcHwbQ2kY6NpEjRZv4D",
      "role": "assistant",
      "created_at": "2026-04-10T08:09:11Z",
      "content": [
        {"type": "text", "text": "I'd be happy to help you draft requirements for your dashboard feature..."}
      ],
      "artifacts": [
        {
          "id": "claude_artifact_01HqRsTuVwXyZa2BcDeFgH4J",
          "version_id": "claude_artifact_version_01KmNpQrSt3UvWxYz5AbCdEfG",
          "title": "Dashboard Requirements Draft",
          "artifact_type": "text/markdown"
        }
      ]
    }
  ]
}
```

**The outer object** describes the chat. `href` is its claude.ai URL. The trimmed fields at this level include `created_at`, `updated_at`, `deleted_at`, `model`, `organization_uuid`, `project_id`, `tags` (an object) and `user` (an object with `id` and `email_address`).

**The message** has an `id` that begins `claude_chat_msg_`, a `role`, a timestamp and an array of content blocks, here a single `text` block.

**The timestamp** must be read together with `role`. This message is from the assistant, so `2026-04-10T08:09:11Z` is the moment Claude finished generating it. On a user message the same field records when the message was sent.

**The artifact entry** has four fields: `id`, `version_id`, `title` and `artifact_type`. An artifact is a versioned document, such as code or Markdown, that the assistant generated or updated in this response. If a later assistant turn in the chat revises the draft, the revision keeps `claude_artifact_01HqRsTuVwXyZa2BcDeFgH4J` as its `id` and appears with a different `version_id`.

**File entries**, removed above, look different. They give `id`, `filename`, `mime_type`, `size_bytes` and `md5`, and the user's uploaded PDF in the full response also has its own `created_at`.